Leila coordinates fundraising for an animal shelter and wants to record each time a visitor completes the donation form. Her volunteer developer asks what the website has to send, and she has no answer yet.

The `gtm-tag-build` skill plans a new Google Tag Manager tag end to end. It is part of Google Tag Manager Skills by PaidSync.ai, a plugin that PaidSync offers in the Claude marketplace. The plan it covers includes these pieces:

- the event that the site must push
- the trigger
- the data layer variables
- the tag itself, with its settings and consent requirement
- a test in preview mode

The first piece is the one Leila's developer asked about, since it names what the site has to push. According to PaidSync, the plugin's skills ask for approval before any change is made.